**Net income and payroll on a Zoho ledger**

A true profit and loss statement for a Zoho Books business has to come from the Reports export, because the connector has no endpoint for P&L, cash-flow or aging reports. What Claude can compute from document lists is invoiced revenue less recorded expenses, a "net income" that must be labelled for what it is. With no P&L, payroll expense is missing too; an export or the payroll connector (`month-end-prep` Step 5a) fills the gap. These rules, including disclosing that figures were built from lists, are in the report-builder skill of Anthropic's Small Business plugin.